An editor at a travel agency has a freelancer's article that goes live tomorrow morning. Parts of it don't sound like the company, but he can't say quickly which problems matter most or how to reword them.

The Marketing plugin for Claude has a command for this check, `/brand-review`. It reviews content against three references: the user's brand voice, style guide and messaging pillars, which are the brand's core messaging themes. Deviations are flagged by severity, which lets the editor see the serious ones apart from the minor ones. The flags come with specific before/after fixes that show the original wording and a corrected version.

```
/brand-review
```

Checking a draft before it ships is one of the command's intended uses, and that is the editor's position with a day left before publication.